**Q: If my CI job links the same pull request URL to a Linear issue twice, will I end up with duplicate attachments?**

You won't. An attachment's `url` is unique per issue in the Linear GraphQL API, so creating it twice updates the existing attachment. The linear-api skill reference in Anthropic's claude-tag-plugins repository describes the general mutation, which links an external URL such as a PR, a doc or a ticket to an issue:

```
attachmentCreate(input: {issueId, title, subtitle, url, iconUrl, metadata})
```

`attachmentLinkURL(issueId, url, title)` is a shorthand for it. Typed links exist too, including `attachmentLinkGitHubPR(issueId, url)`, `attachmentLinkGitLabMR`, `attachmentLinkSlack` and `attachmentLinkZendesk`. Look attachments up with `attachment(id)` or `attachmentsForURL(url)`.